# Worked Example: Spotify's Java gRPC Standardization With Claude

Anthropic's case study of Spotify gives one project as an example of work that platform teams had previously found too costly and complex to undertake.

**The task.** Spotify wanted to enforce explicit context propagation for all Java gRPC services throughout the company.

**The manual cost.** The change was complex and breaking. In many cases it would have taken several hours per service, along with deep gRPC knowledge.

**The machinery available.** Spotify had a background coding agent built on the Claude Agent SDK. Its general process for migrations runs as follows:

1. An engineer describes the transformation in plain text instead of writing a script that manipulates the abstract syntax tree (AST).
2. For a large-scale migration, the prompt is version-controlled in Git, and Spotify's internal orchestration triggers the Claude Code agent across repositories. Individual tasks start from an internal Slack bot that triggers the agent in the background.
3. Before it sends a pull request, the agent verifies its work by running formatting, linting, builds and tests. The purpose is to confirm valid, shippable code, which cuts manual review and repetitive engineering work.

**The result.** According to the case study, Claude automated a majority of the gRPC implementation, and engineers only had to review. Hundreds of Spotify engineers were interacting with the agent at that point.

**What the team saw ahead.** Spotify's team placed the remaining opportunity in capability building more than in raw tooling, which meant helping engineers learn to craft good prompts. It expected better success rates and code quality from deeper Claude Code integration into Continuous Integration infrastructure, and it planned to extend the agent to macOS and iOS codebases to speed up client engineering.